Wen maintains a data pipeline repository on GitHub and has finished trialling an automated sign-off check. He asks a colleague whether he can just tick "required" in branch settings and be done.

That is only one part of the job. Moving Claude Approvals, the check that reports who still has to approve a pull request, from observe mode to enforcement has four steps, in this order:

1. Delete the `mode: observe` line from `.claude/approvals.yml` and merge that change.
2. Rerun Approvals on open pull requests by commenting `@claude approvals rerun`, five minutes after the merge.
3. Require the **Claude Approvals** check in GitHub, with the Claude app as its source.
4. Confirm that Approvals blocks a merge.

Step 3 takes admin access to the repository. Until Wen has done step 2 for an open pull request, he keeps it out of the merge queue.